A recipe site's engineer defined what a good result looks like for a job that standardizes 2,000 recipes, then built a panel to show the check against that definition. Twenty minutes in, the panel is still blank, and he suspects that the definition was lost.

Nothing is lost. In Claude Managed Agents (beta), a session can have a defined outcome, and an agent with dynamic workflows can start workflow runs, which are background executions of a program that runs many agents. No outcome evaluation starts while a run is open. That holds whether the open run is running or idle, so a paused run blocks evaluation as well.

An evaluation can start in the turn where the agent reads the run's result. The panel can show "waiting for the run to end" until `workflow_run.status_ended` has arrived for every run, and expect an evaluation only after that point.